A field sales rep calls the office: her laptop was left in a taxi, and she was signed in to the company's Claude account on it. The administrator wants that access cut off now, but the rep is still on staff and needs Claude tomorrow.

"Sign out everywhere," a beta feature on Claude Team and Enterprise plans, fits this case. It is intended for a lost device or a possibly compromised account, and it ends the member's sign-in sessions immediately while leaving them in the organization. It appears in the three-dot menu beside the member in Organization settings > Members.

It is not a lockout. The member can sign back in straight afterward, which suits the rep. When the aim is to keep someone out, the administrator must also remove that person from the organization or from the identity provider.